Signature lines on a checkpoint of the Access Transparency transparency log (beta) are matched to keys by prefix. For a given key, locate the line named for your origin whose first 4 decoded bytes equal the key's `key_hash`, then verify the remaining bytes with its `public_key`. Reject a newly fetched checkpoint when a required key (one listed in Published key fingerprints as signing on the fetch date, after the permitted exclusions) is missing from the key set, has no signature line, or has a signature that fails. Reject it also when no key is required, for example because no algorithm is supported.